**New to mods. I added `sound` to my theme, but there's no speaker button in the session's title bar. Where do I start?**

Begin with the version. Run `/status` in the Claude Desktop app's Code tab. Theme sound needs Claude Code v2.1.329 or later there, and on earlier versions the `$.theme.set` call fails with an error such as:

```text
theme.set does not know the attribute "sound"
```

If your version is older, update the Desktop app and then start a new local session. Next, confirm that the mod loaded at all. If both check out, look for an out-of-range value in `sound`, or another `$.theme` call in the session that removes your sound. The terminal, the VS Code extension, and the mobile app play no theme sound.